**Does verifying a backup require downtime?**

*I took a database backup of our self-hosted Claude Managed Agents deployment and want to know it's usable before we upgrade. I figured the only real test is stopping everything and doing a full restore. Is that so?*

You don't need an outage. Load the backup into a second database, named `<database>_restored` after your existing one, while your deployment continues to run. Afterward, delete that second database.

The pass criterion is simple: the backup is good if it loads with no error. The approach works on both Kubernetes and Docker Compose, using `age` to decrypt the backup and `pg_restore` to load it.

Stop at the load. Starting a server on the second database would run the backup's unfinished turns again.